Meridian Connector for Xero, listed in the Claude plugin marketplace, includes tools for ledger and asset work. Among them are these eight, which cover accounts, bank transactions, manual journals, fixed assets and tracking:

```
create-account
create-bank-transaction
create-manual-journal
delete-manual-journal
create-fixed-asset
create-fixed-asset-type
create-tracking-category
create-tracking-options
```

Manual journals have both a create tool and a delete tool in this group.